An admin at a robotics company is cleaning up the Claude Console and spots a workspace named **Claude Code** that nobody remembers creating. It looks like clutter, and he is about to retire it along with some finished projects.

Anthropic created that workspace automatically when a member of the organization first signed in to Claude Code with a Claude Console account. Later members who sign in are added the same way, and Claude Code mints a per-user API key there at sign-in.

Archiving the Claude Code workspace means that members of the organization can no longer sign in to Claude Code through Console billing. The effect reaches the whole organization, and archiving a workspace on Claude Platform can't be undone. If the company's engineers use Claude Code through Console billing, he should leave this workspace active.